**Q: Two small ones about the TypeScript SDK: will it take an ordinary key-value map as my custom tool's input schema, and can I see refusal categories in my OpenTelemetry traces?**

Yes to both, starting with version 1.21.0 of the Anthropic TypeScript SDK, released on 2026-12-14.

On the types side, that release began accepting a plain map for a custom tool's input schema, the definition of the input that the tool takes. On the client side, it added the refusal category to OpenTelemetry spans, the units of work that make up a trace. If your project is on a release before 1.21.0, upgrade to get either change.